Daloopa, according to its listing on the Claude marketplace, supplies "high quality fundamental data." The listing names three kinds of origin for that data: SEC filings, investor presentations and any public financial documents. It also says that a hyperlink to the originating document overlays each data point, so the links are attached figure by figure. The description of the data as high quality is the listing's own wording.